# Four kinds of break compared: the break-trace examples

The break-trace skill belongs to the GL Reconciler agent plugin in Anthropic's anthropics/financial-services repository (Claude for Financial Services). It root-causes a reconciliation break, a mismatch between the general ledger (GL) and a subledger, by following the audit trail back to the originating entry on each side and saying what differs and why.

Its diff step compares the two records on posting date, FX rate and date, account mapping, quantity sign and amount sign, since the differing attribute is usually the cause. The finding is then written as a single sentence in the form "⟨side⟩ ⟨did what⟩ because ⟨reason⟩". Four sample statements in the skill show four kinds of break.

| Kind | What differs | Sample statement |
|---|---|---|
| Timing | The date on which each side posts | "GL posted on settle date (T+2) while subledger posted on trade date — timing break, will clear on 2026-05-07." |
| FX | The rate source | "Subledger used WM/R 4pm rate; GL used Bloomberg close — FX break of 12 bps on the base amount." |
| Mapping | The GL account | "Security ABC123 maps to GL account 11420 in the mapping table but the subledger fed 11410 — mapping break, raise to reference-data." |
| Duplicate post | The number of postings | "Subledger posted the trade twice (trade ids 88412 and 88419 are duplicates) — duplicate post, suppress 88419." |

The samples end differently. The timing statement gives a clearing date, the FX statement gives the size of the break, the mapping statement routes the problem to reference-data, and the duplicate statement names the trade id to suppress.